OIDC tokens is the name many platforms use for the signed tokens that say what a workload is. On Claude Platform, Workload Identity Federation (WIF), which lets code call the Claude API with short-lived tokens, depends on a service that issues them, known as an identity provider. GitHub Actions, AWS, Google Cloud, and Kubernetes each issue these tokens. WIF can't be used where no identity provider exists.